**Can I treat a Compliance API local session transcript as a full record of what went on on that laptop?**

You can't. A transcript of a local session, one run on a Claude Enterprise user's machine, shows what Claude was asked to do and what it returned. It does not describe what occurred on the device. File and network activity is visible only where it appears in the transcript's tool calls and tool results. Anything that never reaches the Claude API is not captured. If a project folder contains twenty files and a Claude Code session sends the contents of two, the other eighteen files' contents are absent from the transcript.